The skill-creator viewer groups and color codes benchmark runs by matching an exact string in each run's record. That string has to be either `"with_skill"` or `"without_skill"`. The schemas reference for skill-creator (anthropics/claude-plugins-official on GitHub) places it in a run's `configuration` field, inside the `runs[]` array of `benchmark.json`, which is the output of Benchmark mode.

```json
"eval_name": "Ocean",
"configuration": "with_skill",
"run_number": 1,
```